**Choosing where an organization message appears in Claude Desktop**

Where a message should appear decides which setting to use in Claude Desktop on third-party (3P). A notice that runs across the top of the app window, with no program to install, calls for the `banner` key, not the status line. When each user should be able to close the message, and it belongs on the start screen or in a dialog, the right key is `organizationAnnouncement`. Only a single line above the message box, produced by an installed program, is a job for the status line.